**Two configuration checks for the Ruby MCP client**

Two settings are worth inspecting when `client.rb`, the Ruby client in the Model Context Protocol (MCP) "Build an MCP client" tutorial, reports trouble. One is the value of `ANTHROPIC_API_KEY` in the `.env` file, which must be valid; look there upon seeing `Anthropic::Errors::AuthenticationError`. The other is the set of environment variables that an individual tool needs; confirm that they are all set upon seeing `Tool execution failed`.